**"A plugin withheld its result" in a Claude Code mod**

A command started by a Claude Code mod can have real effects even though the mod's call rejects, because another mod may refuse once output has appeared or the command has exited, and nothing gets undone. If the refusing mod had consumed all the output, the command had already exited, and its reason follows `$.process.spawn ran, and a plugin withheld its result:` at the end of the message. If it had stopped short, the wording is `$.process.spawn started, and a plugin withheld its result:`, and Claude Code stops a command that is still running. Both come from `$.process.spawn`, the mods API's output-streaming method.